**House rules for editing a conversation history (Claude Messages API)**

The `messages` list belongs to your code, but not every part of it may be rewritten. These rules separate the free areas from the fixed ones.

**Do copy Claude's reply whole.** To continue a conversation, put the response's `content` into an `assistant` message with no edits, add the next `user` message after it, and send the request. In the Python SDK, where `message` is the result of the previous `messages.create` call:

```python
messages.append({"role": "assistant", "content": message.content})
messages.append({"role": "user", "content": "Give a shorter version."})
```

**Don't filter blocks during tool use.** A response's `content` array may contain `thinking` blocks and `tool_use` blocks. While tool use is under way, both kinds must go back in the form in which they came. A helper that keeps only the `text` blocks breaks this rule.

**Do write your own earlier assistant turns when you need them.** An entry such as `{"role": "assistant", "content": "Hello!"}` can sit between two `user` messages even though Claude never generated it.

**Don't assume the same freedom for the last entry.** An `assistant` message at the end of `messages` is a prefill, meaning text for Claude to continue. Claude 4.5 and earlier models accept one unless they are retired on your platform, and all other models return a 400 error.